Signing for a Zoom Meeting SDK integration in Unreal depends on two credentials, an identity and a server-side secret. A developer finds them by opening Zoom Marketplace, selecting the Meeting SDK app and going to App Credentials. According to the partner-built Zoom plugin's Unreal reference in anthropics/knowledge-work-plugins, the identity goes in `ZOOM_SDK_KEY` and the secret goes in `ZOOM_SDK_SECRET`, and neither one is optional.